**Hi! Someone handed me a Compliance Access Key and asked for a plugin list. Is that even the right kind of key?**

It is, provided the key carries `read:compliance_org_data` and the Compliance API is on. That scope belongs to the Compliance API, where it covers organization metadata (names, types, roles and groups) and effective settings. While the Compliance API is on, it also grants every `GET` endpoint of the Claude Enterprise Plugins API, so `GET /v1/organizations/plugins` works without a second key.

The access ends at reading. With this scope alone you cannot upload, delete or change a plugin, and you cannot validate a marketplace. Validation requires `read:plugins` or `write:plugins`, and changes require `write:plugins`. If the Compliance API is switched off, this scope alone stops being enough for plugin reads.